The breach-of-fiduciary-duty template in the claim-chart skill of Anthropic's litigation-legal plugin carries a jurisdiction caveat that begins with Delaware. It notes that Delaware's framework distinguishes the duty of care and the duty of loyalty, the latter including good faith, and applies the business judgment rule as a presumption. Entire fairness review, it says, applies in conflict transactions. The caveat adds that demand futility and derivative standing rules add significant procedural elements for derivative claims.